**Q: I'm a banker who spends a lot of time on comps and pitch materials. Does Anthropic have a Cowork plugin that covers that kind of work?**

Yes. Anthropic's investment banking plugin, one of five finance plugins the company built for Cowork, helps bankers with deal workflows. Anthropic names three of them: reviewing transaction documents, building comparable company analyses (the "comps" you mention) and preparing pitch materials. The plugin was introduced in the "Cowork and plugins for finance" announcement and is in Anthropic's public finance plugin repository, where it can be installed directly or used as a starting point to customize for a firm's own workflows.